# Reference card: adjustable and automatic network behavior in the Anthropic Java SDK

This card sorts the Java SDK's handling of Claude API connections into settings that code supplies and actions that the SDK takes unprompted.

## Settings supplied by code

**Retry count.** `maxRetries` on the client builder replaces the default of two retries.

**Timeout for all method calls.** `timeout` on the same builder takes a `java.time.Duration`:

```java
import com.anthropic.client.AnthropicClient;
import com.anthropic.client.okhttp.AnthropicOkHttpClient;
import java.time.Duration;

AnthropicClient client = AnthropicOkHttpClient.builder()
    .fromEnv()
    .maxRetries(4)
    .timeout(Duration.ofSeconds(30))
    .build();
```

**Timeout for one call.** `RequestOptions`, from the `com.anthropic.core` package, carries per-request settings as a second argument next to `params`, the `MessageCreateParams` describing the message:

```java
import com.anthropic.core.RequestOptions;
import com.anthropic.models.messages.Message;

Message message = client
    .messages()
    .create(params, RequestOptions.builder()
        .timeout(Duration.ofSeconds(30))
        .build());
```

Either form of whole-request timeout also cuts off a stream that runs past it.

**Allowed silence in a stream.** A started stream normally fails after 5 minutes without data. Passing `Timeout.builder().read(Duration.ofMinutes(15)).build()` as the streaming request's `timeout` raises that to 15 minutes, and `Duration.ZERO` as the read value lifts the limit entirely.

## Actions the SDK takes by itself

**Pausing between attempts.** The wait equals whatever the `retry-after` response header specifies. Failing that, the SDK applies a short exponential backoff, a series of brief, lengthening delays.

**Keeping the connection alive.** Periodic pings go to the API to soften the effect of networks that drop idle connections. This is a mitigation only, so a large `maxTokens` value should still be paired with streaming.